**Comparing design paths A, B and C1 in rfq-to-quote**

Step 7 of the rfq-to-quote skill, part of the Claude for Manufacturing plugin, builds an internal estimating model in Autodesk Fusion for a quote line. The path depends on the starting material. Path C2 builds from the drawing; the other three each carry a limit of their own.

| Path | Starting point | Limit or fallback |
|---|---|---|
| A | Text specs, no drawing | Each dimension is labelled `from_text`, and the result is a ROM (rough order of magnitude), never a firm quote |
| B | A different prior part's model | The adapted model is always a new document; with no prior model available, the line falls back to C2 |
| C1 | A STEP file, no drawing | Without CAD, the file is read as text and every value is cited and marked unverified |

On path A, the customer document shows the figure as budgetary and says nothing about how it was estimated. The skill declines to send such a line as firm: a firm quote needs a drawing, and that drawing re-runs step 7.

On path B, Claude is told to decline in one line any request to update the prior part's model in place. When the line drops to C2, the model is built from the drawing in a new document and the reason is stated.

On path C1 without CAD, the label reads "C1: STEP read without CAD (unverified)". The next option is a hand-entered feature list, and the last is skipping step 7 with a label.

A separate rule concerns foreign geometry. If it shows up in the Fusion document, step 7 fails for that line and the user is asked to restart Fusion. Nothing is ever built on top of it.